Requiring one particular tool in a Claude Messages API call takes two pieces: the definition in the `tools` list, and the same tool name repeated in the parameter that controls tool selection. Python calls that parameter `tool_choice`, C# and Go call it `ToolChoice`, and Java and PHP call it `toolChoice`. Its type must be `tool`, and the model must accept forced tool use. Claude Opus 5 does, while Claude Fable 5.2 and 5.1, Mythos 5.2 and 5.1, Opus 5.6 and 5.5, and Sonnet 5.6 and 5.5 answer with a 400 error.

```python
client = anthropic.Anthropic()

weather_tool = {
    "name": "get_weather",
    "description": "Get the current weather in a given location",
    "input_schema": {
        "type": "object",
        "properties": {
            "location": {
                "type": "string",
                "description": "The city and state, e.g. San Francisco, CA",
            }
        },
        "required": ["location"],
    },
}

response = client.messages.create(
    model="claude-opus-5",
    max_tokens=1024,
    tools=[weather_tool],
    tool_choice={"type": "tool", "name": "get_weather"},
    messages=[{"role": "user", "content": "What's the weather like in San Francisco?"}],
)
print(response)
```